`aio-answer-first-rewrite`, a skill in Automations.app's AEO & AI Overview Optimizer plugin for Claude, works on a limited section of a page that is supplied to it. The listing says it rewrites that text so readers can understand the direct answer, the evidence, the exceptions and the next steps. Two constraints apply: nuance is not sacrificed, and no AI-only ranking promises are made.